**Reference: tools in the Neon connector for Claude, compared by area**

The Neon connector gives Claude named tools for working with Neon projects. The 24 tools below appear on the connector's Claude marketplace listing in alphabetical order and are sorted here into three groups by subject.

| Group | Tools |
|---|---|
| Projects, branches and organizations | `create_project`, `delete_project`, `describe_project`, `list_projects`, `create_branch`, `delete_branch`, `describe_branch`, `list_branch_computes`, `list_organizations`, `get_connection_string` |
| Schemas, migrations and queries | `compare_database_schema`, `complete_database_migration`, `complete_query_tuning`, `describe_table_schema`, `explain_sql_statement`, `get_database_tables`, `inspect_database` |
| Auth, documentation and logs | `configure_neon_auth`, `get_neon_auth_config`, `get_doc_resource`, `list_docs_resources`, `list_log_fields`, `list_log_field_values`, `fetch` |

With ten entries, the first group is the largest. Projects and branches each have a create, a delete and a describe tool, and the three list tools in the group cover projects, organizations and branch computes.

Seven tools make up the second group. Two of them begin with `complete_`, one for a database migration and one for query tuning, while the other five compare, describe, explain, get or inspect.

The third group also has seven entries and mixes several subjects. Auth has one tool for configuring and one for getting the configuration. Documentation has a list tool and a get tool, and logs have separate list tools for fields and for field values. The remaining entry, `fetch`, is the only tool of the 24 whose name is a single word.